**Need a Remesh subscription to use the connector with Claude? And what will I be able to see once it's linked?**

A Remesh subscription is required. As for visibility, the Remesh connector's listing in the Claude marketplace states that access is permissioned through your Remesh account, so you only see the workspaces and conversations that your account can access. Linking Remesh to Claude doesn't widen that view. If a colleague has run a research conversation in a workspace that your Remesh account can't open, that conversation won't be visible to you through the connector either. Remesh itself is a research platform for structured conversations with hundreds of real participants at once.